**Fable 5.2 on its own is pricey for our big code audits. Can I keep it as the lead, farm the reading out to Sonnet, and get the same results?**

You'd pay much less, but expect lower scores. Anthropic measured this on its defect-search benchmark on Claude Managed Agents. A Claude Fable 5.2 orchestrator at `high` effort, calling Claude Sonnet 5.5 subagents once per part of the corpus, scored a mean F1 of 0.833 for $165 per run.

Compared with Fable 5.2 working alone, the pairing scored 3.2 points below `low` effort for 54% less, 4.3 points below `medium` for 56% less, and 7.5 points below `high` for 71% less. Even Fable 5.2 alone at its lowest tested effort (0.866, $357) outscored the orchestrated version.